**Three habits from older Haiku code that can get a request rejected**

Giving the model a fixed thinking budget, starting its reply for it, and tuning how it samples tokens are three patterns that may appear in code built for Claude Haiku 4.5. In API terms they are manual extended thinking with `budget_tokens`, assistant message prefill, and the parameters `temperature`, `top_p` and `top_k`. According to the warning Anthropic published on October 7, 2026, any one of them can draw a 400 error from its newly launched successor, Claude Haiku 5.5 (`claude-haiku-5-5`).